**Telling a refusal from a dismissal in MCP elicitation**

A user who dismisses a Model Context Protocol (MCP) elicitation without choosing is reported differently from one who says no. Under the 2026-07-28 schema, the client sends `"cancel"` for the dismissal and `"decline"` for the explicit refusal, while a submitted form or confirmed action produces `"accept"`. A server that issued `elicitation/create` reads the outcome from the `action` field of `ElicitResult`:

```json
{"action": "decline"}
```